`compile_policies`, `validate_document`, `extract_fields` and `evaluate` form the end-to-end sequence for a new domain in the Claude Cookbook guide "Content policy enforcement with Claude". They are the guide's own Python helpers. With `dom` holding the loaded policy, schema and context, and `s` holding one sample, the code compiles the policy, confirms that validation returns nothing, extracts fields, evaluates the rules and prints the explanation.

```python
doc, attempts_ = compile_policies(dom["policies"], dom["schema"], dom["context"])
assert not validate_document(doc, dom["schema"], dom["context"])
f = extract_fields(s["submission"], dom["schema"], doc.get("derived_fields", {}))
v = evaluate(doc["rules"], f, s["context"])
print(v.explain())
```